**Building up a streamed reply yourself**

An interface that replaces its display with the latest streamed chunk shows only a fragment, because the Claude Agent SDK does not add text deltas together in its stream events. Keeping the growing reply means appending each delta to a variable you own. In TypeScript, with `let text = ""` declared before the loop:

```typescript
if (message.type === "stream_event") {
  const event = message.event;
  if (event.type === "content_block_delta" && event.delta.type === "text_delta") {
    text += event.delta.text;
  }
}
```

This applies to both wrapper types that carry the raw Claude API events: `SDKPartialAssistantMessage` in TypeScript and `StreamEvent` in Python.